All workloads at a textile mill's software group get their identity from one central provider, and the developer connecting Claude to the loom-scheduling server would like the installer to use it too. The Anthropic Helm chart for MCP tunnels on Claude Platform (research preview) supports this under programmatic access, where a setup component authenticates through Workload Identity Federation with an OIDC token.

By default, the chart projects a Kubernetes ServiceAccount token. A token from another identity provider, such as SPIFFE, Vault or a cloud-SDK sidecar, is mounted with `setup.extraVolumes` and `setup.extraVolumeMounts`, and `api.wif.tokenFile` is pointed at the mount path (the path below is an example):

```yaml
api:
  wif:
    tokenFile: /var/run/identity/token
```

The chart sets the `ANTHROPIC_IDENTITY_TOKEN_FILE` variable to that path, and the setup component reads its token from the file.